# Troubleshooting: null and empty values from the Compliance API's Get chat messages endpoint

These entries cover responses from `GET /v1/compliance/apps/chats/{claude_chat_id}/messages`, which returns one chat's messages along with chat-level metadata such as `name`, `tags`, `user`, `deleted_at`, `project_id` and `href`.

**The chat's `name` is an empty string.**
Check `deleted_at`. It holds the deletion timestamp if the chat was deleted and is null otherwise. The name comes back empty whenever `deleted_at` is set.

**`tags` is `{}` although the chat was tagged.**
An empty map has four possible causes: the chat has no tags, `deleted_at` is set, the chat is currently in a project, or its tags aren't served. Emptiness alone therefore does not show that the chat is untagged. The map also covers only tags set on the chat itself, so a project's tags never appear in it.

**`user` is null.**
This object normally gives the `id` and `email_address` of the person who created the chat. It is null when the API key is restricted to one organization and the creator is no longer a member of that organization.

**An uploaded file has a null `size_bytes`.**
The field reports the byte size of the upload's preferred downloadable variant, if known. Older files that were uploaded before size was recorded have null.

**An uploaded file has a null `purview_sensitivity_labels`.**
This field carries the Microsoft Purview sensitivity labels the file had at upload. Null means that no answer is available, for example because Anthropic had not enabled the field for the organization at the time of upload. Project files always show null. A null here does not mean that the file was unlabeled.